**Q: This is my first multi-step slash command for Claude Code, and I worry people will get lost halfway through. What should I keep in mind when laying out the steps?**

Five workflow design practices cover this. They come from `advanced-workflows.md`, a reference file of the command-development skill in the plugin-dev plugin (`anthropics/claude-plugins-official`):

1. **Clear progression** means numbering the steps and showing the current position.
2. **Explicit state** means not relying on implicit state.
3. **User control** means providing decision points.
4. **Error recovery** means handling failures gracefully.
5. **Progress indication** means showing what's done and what's pending.

For your worry about people getting lost, the first and fifth apply most directly: a user who sees numbered steps, the current position and the remaining work knows where the workflow stands.